`thinking: {type: "enabled", budget_tokens: N}` turns on extended thinking in a Claude API request, with `N` being a thinking budget that the developer picks. The alternative is adaptive thinking, written `thinking: {type: "adaptive"}`, in which Claude determines when and how much to think. Adaptive thinking reliably performed better in Anthropic's evaluations. Availability varies: Claude 4.5 and earlier models support only the budgeted form, and Claude 4.7 and later models reject `budget_tokens` with a 400 error.